The `daily-production-report` floor schematic, in the Claude for Manufacturing plugin, never shows a machine's status by colour alone; every machine prints a word or glyph with its state. The state words are `OK`, `WATCH`, `POOR`, `DOWN`, `NO DATA`, `OEE N/A` and `UNCONFIRMED`, and none is ever dropped to make room. The machine name is abbreviated first, and the full name stays available in the table. Text is never set smaller than the house `--text-xs` size.